`/init` is a Claude Code command that is run once on a project. When it runs, Claude reads the project and writes a file named `CLAUDE.md` containing the project's build commands and conventions.

```
/init
```

With those details recorded, the developer can stop re-explaining the basics. The launch announcement in the Claude Code communications kit places `/init` right after setup, ahead of the first real task.